Two Anthropic organizations, one for experiments and one for the live product, kept getting mixed up at a veterinary-clinic scheduling company. Its admin scripts ran against whichever credential happened to be exported, and the developer wanted each script to show where it was pointed before changing anything.

The Admin API on Claude Platform, which manages the organization itself and sends no messages, has a call for this. In the Python SDK it returns information about the caller's organization:

```python
org = client.beta.organization.retrieve()
print(org)
```

`client` is the default SDK client, which reads an Admin API key (`sk-ant-admin...`) from `ANTHROPIC_API_KEY`. SDK releases from August 26, 2026 on carry `client.beta.organization`.

Some of the company's scripts are in other languages. Common Admin API operations keep the same shape in every SDK and differ only in spelling. In Go, for example, this call is `Organization.Get(ctx)`.